**Prototype's done. What does Amazon Bedrock AgentCore give us for running agents in production?**

Amazon Bedrock AgentCore supplies purpose-built services and tools for deploying agents in production and handling dynamic agent workloads. Anthropic's financial services guide to building autonomous AI agents names these capabilities as examples: secure identity management, memory, code interpretation, web automation, gateway and observability. The guide describes them as working together so that a team no longer needs to manage complex agent infrastructure. It lists AgentCore among the AWS offerings for deploying and operating agents at scale.